**Q: I'm new to mobile work. Once I've run npm install for Zoom's React Native meeting package, the native iOS and Android parts always come along with it, don't they?**

Not always. According to the React Native setup guide in the Meeting SDK skill of the partner-built Zoom plugin (anthropics/knowledge-work-plugins on GitHub), the `@zoom/meetingsdk-react-native` wrapper does not bundle the native iOS/Android Meeting SDK artifacts for all workflows. The npm package is a wrapper, and the native Zoom Meeting SDKs for iOS and Android are separate pieces that it may not bring with it.

The guide's instruction that follows from this is to keep the wrapper version and the native Meeting SDK versions aligned with each other.